One applicable regime's mandatory assessment trigger is enough to require an assessment in Step 3 of privacy triage in Anthropic's claude-for-legal privacy-legal plugin. Whether the company's own criteria, known as the house trigger, were met makes no difference once such a legal trigger applies. The use-case-triage skill has Claude label this result with the equivalent regime-specific mandate or with the classification for a required data protection impact assessment, DPIA MANDATORY.